**Q: If I load the Blast Radius mod, I assume Claude Code will make me approve every single shell command. That sounds exhausting.**

It won't. Blast Radius, a Claude Code mod in the `anthropics/claude-code-playground` repository, steps in only when Claude calls Bash with a command on its risky list, such as `rm -rf`, `git reset --hard`, a force push or a migration. Every other command runs as normal.

For a risky command, the mod stops the call, works out what the command would touch, and opens a pane with two buttons. **Proceed** runs the command and **Cancel** refuses it. After a Cancel, Claude sees both the refusal and the reason for it.